A pull request for a pest-control advice app deletes the screen that says "we couldn't answer that." The author's reasoning is that the C# backend, on `claude-opus-5`, now asks the Claude API to pass declined questions to another model, so the screen is dead code.

The reviewer should reject the deletion. The backend sends this on the beta messages call:

```csharp
Fallbacks = new Default(),
Betas = ["server-side-fallback-2026-07-01"],
```

That is the `"default"` form of server-side refusal fallback, and it depends on the category of the decline. Where the category has a recommended fallback model, that model re-serves the request inside the same call. In every other category the refusal stands, so the app still has to handle a response whose `StopReason` is `"refusal"`. The parameter is documented only for the Claude API and Claude Models on Google Cloud (Anthropic managed).